The ramp skill in Anthropic's legal-clinic plugin (anthropics/claude-for-legal) walks new clinic students through six commands: `/client-intake`, `/draft`, `/memo`, `/research-start`, `/status` and `/client-letter`. For each one, the skill tells Claude to explain three things: what the command does, what it explicitly doesn't do, and what the student verifies before relying on it.